**Q: I want to give Claude Code a long task before I head out, but I'd need to shut my laptop. Won't that kill the job, even in the cloud version?**

It won't if you use a Claude Code cloud session. Cloud sessions, which Anthropic formerly called Claude Code on the web, run on Anthropic-managed cloud infrastructure, and they keep working when your laptop is closed. Anthropic describes the benefit this way: "you can hand off a task and step away instead of keeping your own computer open until it finishes." So you can start the session, give it the task, close the lid and leave while the work continues.